**Q: Coming from frameworks that throw on an unrecognized tool name: is that what the Claude orchestration mode example does too?**

It doesn't throw. Subagents in the Python example for the Claude API are offered two tools, `bash` and `report_findings`. The dispatcher has a catch-all branch for any other name, and its output is packaged like every other tool result:

```python
case _:
    output, is_error = f"unknown tool: {block.name}", True
```

```python
tool_results.append(
    {
        "type": "tool_result",
        "tool_use_id": block.id,
        "content": output,
        "is_error": is_error,
    }
)
```

A call to a tool named `search`, for instance, would be answered with the content "unknown tool: search" and `is_error` set to true. The loop survives, and unless the same response also filed a report, the error goes back to the model with the other results.